**Original text with no error shown in a Claude Code session**

Suppose a hook was set up to strip markdown from Claude Code's replies, yet bold markers still appear and the session reports no problem. This is how a failing MessageDisplay hook script looks, for instance one that calls `jq` on a machine without it. Claude Code renders the unmodified text and records the failure in debug output alone, so that is the place to check.